A media team's Windows tool copies each recorded Zoom session to shared storage, and its maintainer, Lucía, must decide when the file is safe to move. The `monitorEncoder()` function in the Zoom plugin's Windows Meeting SDK local recording example (anthropics/knowledge-work-plugins) watches `zTscoder.exe`, the process Zoom uses for MP4 conversion, with two flags.

```cpp
void monitorEncoder() {
    const std::wstring encoderProcess = L"zTscoder.exe";

    if (IsProcessRunning(encoderProcess)) {
        encoderHasStarted = true;
    }

    if (encoderHasStarted && !IsProcessRunning(encoderProcess)) {
        encoderFinished = true;
        // Now you can upload/move the recording file
        uploadRecording();
    }
}
```

Both flags begin as `false`, and `IsProcessRunning` is the example's helper that looks for a process by name. `encoderHasStarted` is set when the encoder is seen running. The encoder's absence alone does not count as completion: `encoderFinished` becomes true only after it has started and then stopped running. The file can be uploaded or moved from then on.